**How to build a ranked savings shortlist for Claude API spend**

A cost lever is a change that lowers spend, such as prompt caching or batch processing. Its ceiling is the largest saving it could deliver. These steps produce an ordered list of levers while the code is still untouched.

1. **Remove what can't ship.** Confirm each lever on the platform the application uses. Availability on the first-party Claude API does not establish availability on Bedrock, Vertex, Foundry, Claude Platform on AWS, or Claude Models on Google Cloud (Anthropic managed). List unsupported levers as skipped, with the reason.

2. **Gather the spend components.** Use measurements where they exist and estimates otherwise. When working from application logs, read thinking spend from `usage.output_tokens_details.thinking_tokens` on responses that include it. For requests with a server-side step such as compaction, total the entries in `usage.iterations`.

3. **Apply published expectations.** Anthropic's Cost Optimization page quantifies the measured effect of the levers. Take per-model numbers from a fetched copy. If the page could not be fetched, keep that ceiling as a relative bucket.

4. **State each ceiling in the unit the data earns.** Usage and cost reports justify a dollar range marked `measured`. Logs or a bill total justify a percentage of the bill. Code alone justifies "largest / medium / small" or an order-of-magnitude band.

5. **Order the list by ceiling.**

As an illustration, a team holding only a reported $2,000 monthly total might write a ceiling as "10% of current bill (~ $200 at your reported $2,000/mo)". A team with usage and cost reports would write a dollar range for the same lever and label it `measured`.